Mei writes mostly front-end code. She can follow a Python file but would not call herself fluent, and she worries that a course on testing prompts will demand more than that.

For the lessons of the Claude Academy course "Introduction to Evals", reading ability is enough. The course teaches evals, which are tests on your own cases that give you a number to decide from. Its code is Python, with one addition: a GitHub Actions workflow written in YAML, which appears in the "Evals in production" lesson. Mei needs to be able to read both. That same lesson assumes she knows pull requests and CI checks, which she handles every week. A learner who has not worked with those would be missing background that "Evals in production" takes for granted.